Thinking blocks, the parts of a response that hold a model's thinking, follow a direction rule on Claude Fable 5.1 and Claude Mythos 5.1. Anthropic's changelog states that they can be sent back only to the model that produced them or to a newer one. An older model is therefore not a valid destination. Both models have always-on adaptive thinking.